Some git hosts expect a specific username, such as `x-token-auth` on Bitbucket Data Center or `gitlab+deploy-token-N` for a GitLab deploy token. Claude Desktop on 3P handles this when a plugin marketplace's credential script writes two lines to stdout, which become HTTP Basic for a `url` source:

```text
username=x-token-auth
password=<token>
```

GitHub, GitLab, and Azure DevOps accept `x-access-token`, so printing only the token is enough: it becomes that user's git password, or `Authorization: Bearer <token>` for a `url` source. Printing `authtype=Bearer` and `credential=<token>` lines produces a bearer header. The script is the executable named in `credentialHelper`.